A hobbyist who grew up on late-1990s online role-playing games still has the files for one she loved. She wonders whether a single person could realistically bring such an old game back to life, and she wants an account from someone who has done it.

A session from Code w/ Claude 2026 describes such a project. Its title is "Era Online: Resurrecting a 1999 MMORPG with Claude Code". An MMORPG is a massively multiplayer online role-playing game, and Era Online is one from 1999, written in Visual Basic 6. According to the session description, the revival was the work of one person plus Claude. Her question is about the size of the team, and in this case the team was one human, with Claude Code as the tool named in the title.